Most tests for the Anthropic SDK for PHP cannot run until a mock server, set up against the OpenAPI spec, is available. The CONTRIBUTING.md of anthropics/anthropic-sdk-php points contributors to Prism, from the stoplightio/prism repository, for this job. The first command below starts the Prism mock, and the second is the repository's test script, `./scripts/test`.

```sh
$ npx prism mock path/to/your/openapi.yml
$ ./scripts/test
```